**Translating canonical model IDs to Microsoft Foundry deployment names**

On Microsoft Foundry, an administrator picks the deployment names, and those names are used in place of canonical model IDs. A Claude apps gateway that forwards inference to Foundry through a `foundry` upstream therefore has to be told which deployment corresponds to each canonical ID. That mapping is written in `gateway.yaml`, in the top-level `models:` block.